**Timeline: a retry and a runner flag across Claude Code 2.1.326 to 2.1.330**

Two parts of Claude Code changed over several nearby releases: the handling of `max_tokens` errors, and the folders used by the self-hosted runner.

**2.1.326.** Claude Code gained an automatic retry at the limit named in a `max_tokens` error.

**2.1.328.** The self-hosted runner gained `--repository-folder`, which names the folder that sessions use for a repository at `--capacity 1`, in place of its path under the base folder.

**2.1.329.** The automatic retry was removed. For setups behind a gateway whose model takes fewer output tokens, the changelog's advice was to set `CLAUDE_CODE_MAX_OUTPUT_TOKENS` to that limit.

In the same release `--repository-folder` was changed to take most folders in the base folder at `--capacity 1`. With a capacity above 1, a folder there stops start-up. A session of another repository that overlaps such a folder is refused.

Clone locations changed as well. A second host name's clone of the same owner/name was assigned to `_repos/clones/<host>/` in the base folder, without any clone being moved. A repository whose address path holds unusual characters was changed to clone afresh into a new folder. The old clone was left where it was, while rules and volumes naming it stopped applying.

**2.1.330.** The removal made in 2.1.329 was reverted, restoring the automatic retry when `max_tokens` exceeds a model's or gateway's limit.